The Claude Opus 5 System Card and the Claude Sonnet 5 System Card are two distinct documents from Anthropic. The first gives detailed documentation of Claude Opus 5 and is at https://www.anthropic.com/claude-opus-5-system-card. The second does the same for Claude Sonnet 5 and is at https://www.anthropic.com/claude-sonnet-5-system-card. Both appear as their own entries on the Model cards page of the Claude Platform documentation.